A workshop attendee is about to have an agent run its first script against government filing data and asks whether anything must happen before the first company lookup.

One step does come first. The SEC requires a contact identity on automated requests, so the `edgartools-sec-data` skill in the Research Desk workshop (anthropics/cwc-workshops) says to set one before any other call, in every session. With the `edgartools` Python package it looks like this:

```python
from edgar import set_identity
set_identity("Research Desk workshop attendee@example.com")  # use the EDGAR_IDENTITY value you were given
```

The string shown is an example; the attendee substitutes the identity value they were given. An equivalent route is to export the `EDGAR_IDENTITY` environment variable before running Python. Setting it once yesterday is not enough, because the skill asks for it in every session.